**Q: I'm an Owner of our Claude Team organization and Publishing is set to "Requires review." I assume a second reviewer has to approve my own skill before it goes live?**

No second reviewer is involved. Submissions from people who can review requests skip review. That group is Owners plus anyone whose role has Libraries set to "Can manage." When you click "Publish to org" on your own skill or plugin, it's published to the organization library right away, so finish checking it before you click.

One condition applies on Enterprise plans. If Skill and plugin security scanning is on, your item is published once it passes the scan, which automatically checks it for malicious content.